A freelance data analyst named Tobias has been hired to gather product listings from a retailer's site. In past jobs he used one tool to plan the fields, another to inspect the pages, wrote the code by hand, and then worked out hosting separately. He wants to know whether one tool can carry the whole job.

The Zyte Web Data plugin for Claude Code is described in its marketplace listing as an end-to-end web scraping workflow powered by the Zyte API. The workflow covers schema definition (deciding which fields to extract), site exploration, code generation, testing and deployment. Tobias would begin with `/scrape` plus a URL and a description of the data, and finish with `/scrape-deploy`, which sends the completed spider, the crawling program, to Scrapy Cloud.